About a third of the jobs come back wrong at a furniture importer, where Claude Haiku 4.5 sessions on Claude Managed Agents tidy supplier spreadsheets. The developer has built a retry queue to cope.

Claude Haiku 5.5 is the upgrade to test. On Anthropic's Claude Managed Agents task set, Claude Haiku 4.5 as served passed 62% of attempts, while Claude Haiku 5.5 at `medium` effort (the setting for thinking, tool calling, and self-verification) passed 93%. Token cost per attempt dropped from $0.041 USD to about $0.010 USD. Cheaper attempts and more passes together meant about 84% less per passed attempt.

Those figures come from one run per model. The developer should work through the migration guide, audit the prompts, and compare pass rate and cost per passed attempt on the importer's own spreadsheets.